# How to turn off thinking on Claude models where it is on by default

Four models in the Claude Messages API use adaptive thinking, the mode in which Claude decides when and how much to think, whenever a request leaves out the `thinking` parameter: Claude Sonnet 5.5, Claude Haiku 5.5, Claude Opus 5, and Claude Sonnet 5. Omitting the parameter therefore does not stop thinking. You have to send an explicit value, and the value depends on the model.

**Step 1: Check the effort level.** Effort is the setting in `output_config` that steers thinking depth, and it runs `low`, `medium`, `high`, `xhigh`, `max` in increasing order. Claude Sonnet 5.5, Claude Haiku 5.5, and Claude Opus 5 require `high` effort or below for turning thinking off, so choose `low`, `medium`, or `high`.

**Step 2: Send the value that matches the model.**

For Claude Haiku 5.5 (`claude-haiku-5-5`) and Claude Opus 5 (`claude-opus-5`), use the `disabled` type:

```json
{
  "thinking": {"type": "disabled"},
  "output_config": {"effort": "medium"}
}
```

Claude Sonnet 5 (`claude-sonnet-5`) takes the same `thinking: {"type": "disabled"}` value.

Claude Sonnet 5.5 (`claude-sonnet-5-5`) is the exception, because `disabled` gets a 400 error there. Send `between_tools` instead, which turns off up-front thinking, meaning the thinking that comes ahead of the response:

```json
{
  "thinking": {"type": "between_tools"},
  "output_config": {"effort": "medium"}
}
```

**Step 3: Keep the `between_tools` object minimal.** This type accepts no other field, so remove anything else from the `thinking` object, such as a `display` setting left over from an adaptive configuration.